**My shell script pipes input into mcpdo, and I'd rather not write `@my-server` on every line. Can it just use the connection I used last?**

Yes. Set `MCP_ALLOW_DEFAULT_CONNECTION` to `1`. With that value, a command from the experimental `mcpdo` client that has neither the `@name` shorthand nor `--connection` uses the most recently used connection, even when stdin is not a TTY:

```bash
MCP_ALLOW_DEFAULT_CONNECTION=1 mcpdo tools/list
```

Keep in mind that every shell shares one `mcpdod` daemon by default, with its connections usable from any of them. When a script must hit one particular MCP server, name it explicitly, as in `mcpdo @my-server tools/list`.